To give one team, or one environment, separate members along with separate spend and rate limits for the Claude API, add a workspace to the Claude Console organization. Having its own members and limits is something an added workspace supports. Even an organization that never adds any still has one, because every Claude Console organization includes a default workspace.